Quarterly reports at a bookkeeping firm take ages to reconcile, so the firm's Claude agent hands that job to a slow tool and keeps answering questions in the meantime. The developer also relies on preserved thinking and worries that a placeholder answer, followed much later by the real numbers, will fail its prefix check on the conversation history.

Async tools on the Claude API work with preserved thinking. An async tool is a slow tool call answered right away with `status: "running"`, and its real result arrives later. Both the running result and the late result pass the prefix check. Some edits to the history can still fail it, for example changing a result that comes before a response with a thinking block. What happens after a failed check depends on the model. Async tools need a hand-written loop, because the SDK tool runner doesn't support them.